`computer_20251124` and `computer_20250124` are earlier computer use tool versions that Claude Opus 5.6 rejects with a 400 error, as it does any other earlier version. Computer use on this model works through the toolset `computer_toolset_20260801`. The Claude API's error message identifies the type it refused, after this opening text:

```text
'claude-opus-5-6' does not support tool types:
```